# Code review: a script that reads memory history on Amazon Bedrock

The script under review uses the Claude API beta on Amazon Bedrock to fetch a memory version, which is one recorded change to a memory in a memory store. The author also plans a later step that lists items with their content. The submitted call to Retrieve a Memory Version was:

```bash
curl https://bedrock.$AWS_REGION.amazonaws.com/anthropic/v1/memory_stores/$MEMORY_STORE_ID/memory_versions/$MEMORY_VERSION_ID \
    -H 'anthropic-version: 2026-10-21'
```

**Signing is missing.** A curl request to this endpoint is signed with AWS SigV4 credentials. Add `--aws-sigv4` with the string `aws:amz:$AWS_REGION:bedrock`, supply the key pair through `--user`, and send the session token as `x-amz-security-token`.

**Headers.** `anthropic-version` (a string) and `anthropic-beta` (an array of `AnthropicBeta`) are each optional on this endpoint. Anthropic's example request includes both, so I suggest adding `anthropic-beta: managed-agents-2026-04-01` next to `anthropic-version: 2026-10-21`.

The revised call:

```bash
curl https://bedrock.$AWS_REGION.amazonaws.com/anthropic/v1/memory_stores/$MEMORY_STORE_ID/memory_versions/$MEMORY_VERSION_ID \
    -H 'anthropic-version: 2026-10-21' \
    -H 'anthropic-beta: managed-agents-2026-04-01' \
    --aws-sigv4 "aws:amz:$AWS_REGION:bedrock" \
    --user "$AWS_ACCESS_KEY_ID:$AWS_SECRET_ACCESS_KEY" \
    -H "x-amz-security-token: $AWS_SESSION_TOKEN"
```

**Leaving out `view` is fine here.** That optional query parameter, typed `BetaManagedAgentsMemoryView`, controls whether the returned object includes `content`, and a retrieve defaults to `full`.

**The planned list step behaves differently.** List operations default to `basic`, as create and update operations do, so the step must ask for `full` to get content. Once it does, a page holds no more than 20 items. The step should not assume that one response covers a longer history.